The runbook for a fleet-maintenance advisor says only "connect the AWS side to the Anthropic side," and the engineer following it can't find a single command that does so. The product serves Claude to trucking firms on Amazon Bedrock.

Linking a firm's Bedrock project to its user profile for Enterprise Frontier Safeguards (EFS) takes one call to each company. AWS issues a new application token for the project:

```bash
aws bedrock start-trusted-access-program-project-application \
  --program-identifier anthropic-efs \
  --project-identifier "$PROJECT_ID" \
  --region us-east-1
```

The `applicationToken` in the response lasts about an hour, so the second call should follow soon. He posts it as `application_token`, alongside the project's ARN as `workspace_arn`, to Anthropic's `/v1/user_profiles/{profile_id}/providers/aws/bedrock_workspaces` endpoint. That request needs an Organization Admin's credential and the beta header `anthropic-beta: user-profiles-bedrock-workspaces-2026-10-21`. Success returns an ID starting with `bewo_`.